Nadia, a VP of strategy, has a chart image and a page of notes from a revenue analysis in Claude Cowork. What she actually needs is one finished slide, and she is about to paste the image into PowerPoint, resize it, and type the numbers beside it.

Claude Cowork can go straight to that deliverable. It creates a formatted PowerPoint slide with the chart and key takeaways and saves it to a folder she names. In the same conversation, Nadia sends a follow-up prompt:

```
Create a single PowerPoint slide with the chart, the key numbers, and three bullet points I can use as talking points. Save it to my board-prep folder.
```

The slide lands in her board-prep folder with no download from the chat. She confirms the revenue figures against an original board deck before the meeting.